Thandi leads a front-end team and has asked Claude Code to stick to a vendor's official docs when it looks things up online. She would like evidence of whether searches are actually being narrowed to that site.

A `PreToolUse` hook gives her that view. It is a handler that Claude Code calls before a tool runs, passing JSON about the call. For the `WebSearch` tool, `tool_input` includes `query`, the search string, and two optional arrays. With `allowed_domains`, only results from the listed domains are included, while `blocked_domains` excludes results from the domains it lists. Her script logs `query` and checks for `allowed_domains`, allowing for calls where neither array appears.

```json
{
  "hook_event_name": "PreToolUse",
  "tool_name": "WebSearch",
  "tool_input": {
    "query": "react hooks best practices",
    "allowed_domains": ["docs.example.com"]
  }
}
```